**`claude_code.tool.execution` span for Code Mode calls**

The `claude_code.tool.execution` span is where OpenTelemetry traces from Claude Code v2.1.333 or later place tool calls made by Code Mode code. Code Mode is an experimental feature, off by default, in which Claude writes JavaScript that makes several tool calls in one step, and a tool named `REPL` runs that JavaScript. Each call from the code appears beneath the execution span of the `REPL` call that ran it. The span types match those of a tool call that Claude makes directly.